**Q: We need to keep costs down on a Claude Managed Agents agent of type `multiagent_20261001`. How do I switch off workflow runs, and will my next agent update undo it?**

Set this in the agent's `multiagent` config:

```
workflows: {"type": "disabled"}
```

Dynamic workflows are on by default for this type in Managed Agents (beta), so disabling them takes that explicit value. Use it when workflows aren't wanted or when cost has to stay low, since every agent in a workflow run uses tokens.

The setting survives later updates as long as they leave `workflows` out. An update that sends `workflows: null` behaves differently: it enables workflows again. If your update code fills unset fields with null, check that it omits this one.